**Python, hand-rolled Claude agent loop. Where does the try/except go?**

Around each individual tool call, inside the loop over `response.content`. A Claude API response can hold several `tool_use` blocks (requests to run a tool), so each gets its own `try`/`except Exception as exc`. Success appends the JSON-encoded result; failure appends the exception text with `"is_error": True`. Here `run_tool` is your own function that executes a tool by name:

```python
tool_results = []
for block in response.content:
    if block.type == "tool_use":
        try:
            result = run_tool(block.name, block.input)
            tool_results.append({
                "type": "tool_result",
                "tool_use_id": block.id,
                "content": json.dumps(result),
            })
        except Exception as exc:
            tool_results.append({
                "type": "tool_result",
                "tool_use_id": block.id,
                "content": str(exc),
                "is_error": True,
            })
```

Either branch adds exactly one `tool_result` for the call.